A failing check, a review comment, or a merge conflict on a GitHub pull request can be picked up by an agent, handled in a cloud session, and answered with commits and replies on that same pull request. This is how PR Steward operates: the problem comes from GitHub, the work runs in the cloud, and the results return to GitHub. Claude organizations on Team and Enterprise plans can use PR Steward in public beta.